# The shape of a `BetaSpendLimitIncreaseRequest`

Get Spend Limit Increase Request, a beta organization endpoint of the Claude API, answers with a `BetaSpendLimitIncreaseRequest` object. Anthropic's example 200 response has ten top-level fields: `id`, `actor`, `created_at`, `period`, `resolution`, `resolved_at`, `resolved_by`, `spend_summary`, `status` and `type`. The `type` field carries the value `"spend_limit_increase_request"`.

Several of these fields hold short values. The example shows a request whose `status` is `"approved"` and whose `period` is `"daily"`. Its `resolution` is a small object, `{"type": "decision"}`, not a bare string. Both `created_at` and `resolved_at` are timestamps written like `"2019-12-27T18:11:19.117Z"`.

Two fields, `actor` and `resolved_by`, describe users and have the same layout in the example. Each one has `type` set to `"user_actor"`, a `user_id`, an `email_address`, a `name`, and a boolean called `deleted`.

The excerpt below omits `resolved_by`, which looks like `actor`, and the larger `spend_summary` object:

```json
{
  "id": "id",
  "actor": {
    "deleted": true,
    "email_address": "email_address",
    "name": "name",
    "type": "user_actor",
    "user_id": "user_01WxYzAbCdEfGhJkMnPqRsTu"
  },
  "created_at": "2019-12-27T18:11:19.117Z",
  "period": "daily",
  "resolution": {
    "type": "decision"
  },
  "resolved_at": "2019-12-27T18:11:19.117Z",
  "status": "approved",
  "type": "spend_limit_increase_request"
}
```

These values come from one example response. A real request has its own ID, users, timestamps and status, and `pending` is another status that a request can have.